An approval that Anthropic gave for specific workspaces doesn't extend to a workspace you are only now creating. For Enterprise Frontier Safeguards (beta), the way through depends on your arrangement. Without Legacy Zero Data Retention (ZDR), there are three steps: make the workspace with no bucket, have it approved through your Anthropic account team, and attach your Amazon S3 bucket afterward. With Legacy ZDR, go to the account team directly. The Claude Admin API flags this situation on a Create Workspace request with the code `grant_required`.